To leave the credential and base URL out of C# source code, a developer using the Anthropic C# SDK sets whichever of `ANTHROPIC_API_KEY`, `ANTHROPIC_AUTH_TOKEN` and `ANTHROPIC_BASE_URL` apply and passes nothing when building the Claude API client. Manual configuration through properties such as `ApiKey` is also supported, as is a mix of properties and variables. The form that draws its configuration from those variables is the argument-free `AnthropicClient client = new();`.